A cloud admin removes the `AnthropicVerification` role from an AWS account and finds that the account remains linked in Anthropic's Verification Portal. This is how the platform behaves, and the same holds for a Google Cloud project or an Azure subscription. The link outlasts the grant that was used to verify it, so the admin's action counts as revoking verification access, not as unlinking.